**Writing a mock for the plugin list endpoint. What do the nested fields look like, and can any be null?**

`GET /v1/organizations/plugins` in the Claude Enterprise Plugins API returns plugins in `data`, next to a `next_page` token. A trimmed example:

```json
{
  "data": [{
    "owner": { "type": "organization" },
    "marketplace_id": "marketplace_01Lp8uM5qS1yG6tV3aW4kQ7r",
    "created_by": { "type": "api_actor", "api_key_id": "apikey_01Nq9vN6rT2zH7uW4bX5mR8s" },
    "organization_installation_preference": "available",
    "organization_installation_preference_inherited": true,
    "content_scan": { "status": "completed", "assessment": "pass", "reason": null },
    "components": [
      { "type": "skill", "name": "account-research", "description": "Researches a customer account before a call." },
      { "type": "mcp_server", "name": "crm", "description": null }
    ],
    "reach": "remote"
  }],
  "next_page": "page_xK9f2LqT7vNw3pRzBd8sHy"
}
```

Two nulls show up: `content_scan.reason` on this passing scan, and the `description` of the `mcp_server` component, so your mock and parser should allow both. Mirror the prefixes too: `marketplace_` for the marketplace, `apikey_` for the creating key and `page_` for the paging token.